A developer building a real-estate listing writer keeps her key in Google Cloud KMS. She is about to register it with Claude Platform and wonders whether its short name is the value to pass.

For a customer-managed encryption key (CMEK) in Google Cloud KMS, the Admin API takes the full key resource name. It starts with `projects/` and includes the location, key ring, and key. It goes in `key_name`, with the type `"gcp"`. In the Python SDK, authenticated with an `org:admin` access token:

```python
client = anthropic.Anthropic()

external_key = client.organization.external_keys.create(
    display_name="<friendly-name>",
    geo="us",
    provider_config={
        "type": "gcp",
        "key_name": "projects/<project-id>/locations/<region>/keyRings/<keyring-name>/cryptoKeys/<key-name>",
    },
)
```

The result is an external key whose `id` she uses to validate and attach it. Claude Models on Google Cloud (Anthropic managed) has separate CMEK setup steps.